**URL-referenced images in the Python SDK**

A URL-referenced image is an image block whose `source` names the picture's web address. With the `anthropic` Python SDK, such a request skips two chores: the program neither downloads the file nor encodes it as base64. The following call asks Claude Opus 5.6 about a hosted JPEG through the Messages API:

```python
import anthropic

message = anthropic.Anthropic().messages.create(
    model="claude-opus-5-6",
    max_tokens=1024,
    messages=[
        {
            "role": "user",
            "content": [
                {
                    "type": "image",
                    "source": {
                        "type": "url",
                        "url": "https://platform.claude.com/docs/images/vision-example.jpg",
                    },
                },
                {"type": "text", "text": "What is in the above image?"},
            ],
        }
    ],
)
```